**Scope of stripping: thinking blocks only**

Stripping of earlier thinking targets one kind of content. When Claude Haiku 4.5 receives a user message that isn't a tool result, its earlier thinking blocks (reasoning) are removed, and the rest of the request stays: user messages, the `tool_use` call, the `tool_result` reply, the assistant's text, and the cache breakpoints set for prompt caching. A miss from the first removed block still follows, even though the breakpoints remain. The same default applies to Claude Sonnet 4.5, Claude Opus 4.1, Claude Opus 4 and Claude Sonnet 4 on platforms that still serve them.